**Where in the error body is the code?**

*Got a 403 deleting an org invite via the Claude API. I want to test for `sandbox_egress_restricted`. Which field?*

Look at `error.details.error_code` in the response body. For the Claude API's Delete Invite endpoint (`DELETE /v1/organizations/invites/{invite_id}`, a beta organization endpoint that deletes a pending invite), the endpoint's listed error code is carried in that nested field: inside `error`, then `details`, then `error_code`. So `sandbox_egress_restricted`, which has HTTP status 403, is the value you compare that field against. The endpoint can also return the general HTTP errors that any method can return, so check the field rather than relying on the status alone.